**Q: I saw "redacted thinking" mentioned in a code review comment on our Claude API client. Is that a real thing in responses, and what should I learn about it?**

A: It's real. A Claude API response can include redacted thinking blocks alongside ordinary thinking blocks, so a client that works with thinking should expect both kinds. Four aspects of these blocks are documented: their summaries, their signatures, how they stream, and how to send them back to the API. Match those to your code. The streaming behavior matters to whatever consumes streamed responses, and the rules for sending blocks back matter to whatever builds the next request in a conversation. Anthropic's thinking blocks reference covers both block kinds and all four aspects.